`tool_choice` is the Claude API request parameter that governs tool calling, and it has only two supported values when manual extended thinking is on. Manual extended thinking is the legacy mode set with `thinking: {"type": "enabled"}` and a `budget_tokens` value. The accepted settings in that mode are:

```json
{"type": "auto"}
```

```json
{"type": "none"}
```

The first is the default. Neither one forces a tool call, so forced tool use is not possible in this mode. Claude 4.7 and later models reject manual extended thinking altogether with a 400 error.